# How to write the CLAUDE.md hot cache for the memory-management skill

In Anthropic's productivity plugin (repository anthropics/knowledge-work-plugins), the memory-management skill uses `CLAUDE.md` as working memory, which it calls a hot cache: a short file meant to cover 90% of daily decoding needs for shorthand and names. These steps follow the skill's template.

1. **Start with Me.** Give the user's name, role and team, plus one sentence about what they do.
2. **Add People.** Limit the table to the top ~30 people the user interacts with most.
3. **Add Terms.** Include the ~30 most common acronyms and terms.
4. **Add Projects.** List the active ones, between 5 and 15.
5. **Finish with Preferences.** The template's samples include "25-min meetings with buffers" and "No meetings Friday afternoons".

Each of the People, Terms and Projects tables closes with a line pointing to the fuller files. The People and Projects parts of the template look like this, with invented sample entries:

```markdown
## People
| Who | Role |
|---|---|
| **Todd** | Todd Martinez, Finance lead |
→ Full list: memory/glossary.md, profiles: memory/people/

## Projects
| Name | What |
|---|---|
| **Phoenix** | DB migration, Q2 launch |
→ Details: memory/projects/
```

The Terms table points to `memory/glossary.md` in the same way.

Tables are the recommended format because they are compact, and the format target is about 50–80 lines in total. The skill says that its tiered lookup keeps the file lean, at about 100 lines, while the `memory/` directory supports unlimited scale.